Moving a company's mailboxes to a new server takes a long time, and the administrator wants interim counts along the way. The developer's loop, modeled on Anthropic's Python tutorial, reports nothing until the migration ends.

Async tools on the Claude Messages API support progress updates, but the tutorial's program sends none. Adding them takes two changes.

The code that waits for and collects results handles only calls that finish, so it must be extended to handle new output as well. The helper that adds results to `messages` also has to change, following the rules for what to do after a response that is left out of the history. It must tell a call's first running result (the immediate answer to a slow call) from a progress update. `status` can't make that distinction, because it is the same in both.

If the helper skips an update, keep that output and send no request.